**I posted my comment on a Claude design. How do I back out and close the whole panel by keyboard?**

Press Escape twice, then use Tab. On a Claude Design design or a Claude Slides deck, the first Escape after posting closes the comment box. The second one ends comment mode and puts focus back on the "Comment" button in the artifact panel's header. Don't count on a third Escape to shut the panel: Escape closes the panel only when focus is on the panel itself, and on a header button it acts on that button instead. From "Comment," press Tab until you reach "Close" and activate it with Return or Space. Escape and Tab are the same on Mac and Windows.